**Which MCP tools does tres-invoice-bill-matching call, apart from its GraphQL queries and mutations?**

Three TRES MCP tools appear in the verified operations list of the `tres-invoice-bill-matching` skill, part of the TRES Finance plugin for Claude Code. `get_viewer` supplies the organization's identity: the skill begins with it and tells the user "You're connected to **{orgName}**.", which makes mistakes recoverable when someone has the wrong token. The other two, `introspect` and `build_query`, handle schema discovery. When a query or mutation fails with "unknown field" or "invalid enum", the skill directs Claude to call `introspect(<TypeName>)` or `build_query(<operationName>)` and adjust the call instead of guessing, since field names, enum values and argument shapes can drift.